A physician drafting her first drug trial has defined what counts as a surprise risk to participants, but her draft never says who tells whom, or how fast, when one happens.

The NIH/FDA clinical trial protocol template bundled with the clinical-trial-protocol skill in Anthropic's anthropics/healthcare GitHub repository reserves Section 8.4.2, "Unanticipated Problem Reporting", for this. It addresses investigators' responsibilities for reporting unanticipated problems (UPs) and instructs the writer: "Describe the UP reporting procedures, including timeframes." It follows Section 8.4.1, where the trial's definition of a UP is given.

The italic instructions are deleted from the finished protocol, and the bracketed example text is customized to her trial or removed. The template is a suggested format for NIH-funded Phase 2 and 3 trials under an FDA Investigational New Drug (IND) or Investigational Device Exemption (IDE) application.